Daniel is tidying a repository and wants to rename a few exported functions in one subdirectory. He can update every caller he sees, so the change looks harmless. He is also puzzled that the code there never reads the action's inputs.

The subdirectory is `base-action/` in anthropics/claude-code-action, the repository for Claude Code Action, and the callers he sees are not the whole picture. `base-action/` is also published standalone as `@anthropic-ai/claude-code-base-action`. The repository's CLAUDE.md gives a direct instruction about it: "Don't break its public API." Daniel should leave anything that belongs to that public API working as it does.

The missing inputs have a separate explanation. `base-action/` reads its config from environment variables prefixed with `INPUT_`, which `action.yml` sets, and not from action inputs directly. To follow a setting into `base-action/`, Daniel looks in `action.yml` for its `INPUT_` variable.